**Can a bad push get my plugin pulled from the Claude directory?**

*I've been holding off on a large refactor because I'm worried. If the new commit fails the security scan, I assume my listing vanishes until I fix it, and people lose the ability to find the plugin. True?*

That isn't what happens. Each new version of a listed plugin goes through the Claude directory's validation and security scan, but a version that doesn't pass leaves your listing in place. The same holds when a version is held for a reviewer. In both cases the directory continues to serve the last version that was published, and it keeps doing so until a newer version is published. Your refactor simply won't be the live version until then.